Two members of a photography club try to open up their pages on Claude to visitors, and each hits a different message.

Wen sees "Your profile is private. Making it public isn't available for your account." On a Claude profile, this means the plan or region may not support public profiles. Making a profile public requires a Pro, Max, or Ultra plan and isn't available in all regions. Wen can still keep her username, the unique public @name on her account.

Diego sees "Your photo can't be used on a public profile." His fix is to choose a different photo and try again. He clicks his picture and either uploads a PNG, JPEG, or WebP file up to 10MB or chooses an avatar. The new picture is also his Claude account photo.

Claude profiles and usernames are in beta on Ultra plans.